An overfitted detection change, one that works only on the examples it was shown, surfaces as a regression on a sealed holdout set hidden from the system. Two further rules apply: the evals are off limits to the loop, which can edit only detection logic, and proposer and approver are never the same model. To get the statistical significance of several evaluation runs for a fraction of the cost, noisy cases are identified, examined more closely and their judgments cached per case. Anthropic's case study credits these measures to Doppel and its self-healing loop.